Nothing in a freelancer's knitting-pattern explainer scores the answers. She reads a few Claude API replies by eye after each change and calls it good. Now she wants the app faster and expects to be asked how much accuracy she would give up.

With no eval, meaning no test that scores output quality for the project, `/claude-api latency-optimize` skips the question "How much can quality drop?" because neither answer could be verified. It says this instead: "No eval, so quality can't be checked. I'll label results 'quality not checked'."

Timing runs can still take place once she approves the spend, and their numbers carry that label. The changes remain proposals. None is called a win until an eval shows that quality held and a measurement shows that the wait fell on her workload, and that includes caching, streaming and limits.